**Three tiers of the GL Reconciler compared**

GL Reconciler, a managed-agent template in the anthropics/financial-services repository, has to read statements from counterparties and custodians. Outsiders write those documents, and they may carry adversarial instructions. The template therefore splits the work into tiers, arranged so that a payload hidden in a statement cannot reach a shell, a write tool or a firm system.

| Tier | Touches untrusted documents? | Tools | Connectors |
|---|---|---|---|
| `reader` | Yes | `Read`, `Grep` only | None |
| Orchestrator | No | `Read`, `Grep`, `Glob`, `Agent` | Read-only GL and subledger MCPs |
| `resolver` (Write-holder) | No | `Read`, `Write`, `Edit` | None |

Reading the table row by row shows how exposure and capability are kept apart. Of these three tiers, the `reader` alone opens outsider documents, and it can do nothing beyond reading and searching: it has no write tool and no connector.

The orchestrator is the tier with connections to firm data, through read-only MCP connectors for the general ledger (GL) and the subledger. It stays away from untrusted documents.

Write access sits with the `resolver`, which holds `Write` and `Edit` alongside `Read` but has no connectors. Its job is to write the exception report into `./out/`, and it never opens an outsider file.